**`memoryStores.delete` has no counterpart for deployments or dreams**

`memoryStores.delete` authorizes `DELETE /v1/memory_stores/{memory_store_id}` on Claude Models on Google Cloud (Anthropic managed). It sits beside `memoryStores.archive`, which authorizes `POST /v1/memory_stores/{memory_store_id}/archive`, and the Admin and User roles include both. Two other resources offer only half of this pair. Deployments have `deployments.archive`, and dreams have `dreams.archive`, but neither has a delete permission. Dreams is a research preview feature that requires an access request.